**Q: We'd like our Zoom cobrowse tokens to last a whole week so we don't have to reissue them so often. Will that work?**

A week is beyond the stated limit. For Zoom Cobrowse SDK JSON Web Tokens (JWTs), the expiration has a maximum of 48 hours and a minimum of 30 minutes. These limits appear in the payload field table of the cobrowse get-started guide in the Zoom plugin for Claude, part of Anthropic's knowledge-work-plugins repository.

The expiration goes in the `exp` field, a required epoch timestamp. It sits alongside `iat`, also required, which records in epoch time when the token was issued. The field table covers the payloads of both customer tokens (`role_type` 1) and agent tokens (`role_type` 2).